**Q: Newbie here. My Claude eval page jumps right into a giant table followed by walls of text. What's missing?**

It needs an introduction and some folding. A hand-written eval or hillclimb page starts by stating what it is:

- the flow, cases x reps, the grader and the model, listing whichever of these exist so far
- the time the page was built
- one plain sentence on what the page shows

Reps are repeated attempts at the same case, so 40 cases tried 3 times each is 40 x 3. As for the walls of text, anything long should be collapsed by default so that the reader expands it when needed.